**A stated plan at the start and a recap at the end from Claude Sonnet 5.5**

A developer reviewing an agent's work may want one line of intent ahead of the first tool call and a brief summary at the close. Claude Sonnet 5.5 complies when asked for updates at set points like these, which are most useful when a human is in the loop. Before adding the request, delete any wording that suppresses updates, "hold all findings for the final response" being a typical case. The place to ask for the updates is the system prompt.